A route name in a Claude Enterprise MCP tunnel is the name that the connector URL's subdomain must match, and it should use hyphens instead of underscores. A wildcard certificate doesn't cover an underscore. A route called `hr_tools`, for example, leads the proxy to log `tls handshake failed` for each request to it, while `hr-tools` avoids that cause. Because the connector URL changes with the name, a rename also means adding the connector with its new URL.